# A design conversation about a chart-drawing agent on Claude Fable 5.2

Two engineers discuss an analytics agent built on the Claude API. Its plotting tool produces charts, and users also paste in screenshots.

**Mara:** Long sessions fill up with images. I planned to drop the oldest ones before each request.

**Deniz:** Claude Fable 5.2 has preserved thinking, which ties every `thinking` block to the messages before it. Dropping an old image changes those messages, so the reasoning after it is lost or the request fails. Sizing has to happen at ingestion. We truncate tool output, downscale images and count tokens before the first request that carries them, then leave them untouched.

**Mara:** And if the conversation still grows too large?

**Deniz:** Server-side compaction or server-side context editing handles that. Context editing covers tool-result clearing and thinking clearing. Neither mechanism counts as an edit.

**Mara:** Which approach comes first for images?

**Deniz:** Downscaling on arrival, enough that we can afford to keep all of them. No other option loses nothing.

**Mara:** Our charts currently go back as a separate user message.

**Deniz:** Move them into the `tool_result` of the plotting tool. That's the second choice. Context editing can clear old tool results on the server, while an image in a plain user turn has no server-side pruning at all.

**Mara:** The pasted screenshots are user-turn images. Suppose we truly need a limit there.

**Deniz:** Then the set we strip must be a deterministic function of the append-only history, and we strip to the cap minus some headroom. The crossing then comes once every N images, not on each request. We should also state plainly that every crossing is still an edit and costs the reasoning after it.